**A study-buddy chat that resends every old message**

Priya built a study-buddy app for nursing students with the Anthropic Python SDK. It has no tools, only questions and answers. By the fiftieth exchange, every API call carries all fifty exchanges.

She needs context compaction, which means replacing a long conversation history with a summary. The SDK's `compaction_control` parameter works with `tool_runner` for agents that use tools, so a plain chat app has to compact by hand. The Claude Cookbook guide "Automatic context compaction" (November 24, 2025) laid out five steps:

1. Track token usage after each response.
2. Check the total against a threshold.
3. Ask Claude for a summary once it is exceeded.
4. Replace the message history with that summary.
5. Let the next user message build on the summary instead of the full history.

For Claude Opus 4.6, the guide recommended server-side compaction, which needs no SDK-level configuration.